The Meeting SDK iOS 5-Minute Preflight Runbook, part of the partner-built Zoom plugin for Claude, includes a warning about naming: "SDK/API names can drift by version; validate current names against docs/raw-docs before release." A name used with one version of the Zoom Meeting SDK for iOS may therefore differ in another. The runbook asks that current names be checked against the docs or raw docs before a release goes out.